Anthropic's enterprise-search plugin is built to search all of a company's connected tools at once, yet its search skill also covers the smallest working setup. The skill's final note reads: "If only one source is connected, still provide useful results from that source". A source is a tool connected through MCP, such as chat, email or cloud storage, and Claude is told to work with the single one available.